**Asking Claude about soccer, cricket, tennis and more**

A question about a Champions League result or the Serie A standings is one that Claude can look up, and the same holds for the Bundesliga, La Liga, Ligue 1 and the English Premier League. Outside soccer, coverage extends to cricket, MMA, tennis, golf and NASCAR, although the last two come without detailed game stats. Answers are text only on all platforms for now. This coverage belongs to the sports scores capability of the Claude apps.